**Q: Which fields show the before and after state for synced Claude Code memory or settings in the compliance feed?**

Look at the checksums. In the Compliance API feed at `GET /v1/compliance/activities`, both `claude_code_user_memory_updated` (a user's synced private Claude Code memory changed) and `claude_code_user_settings_updated` (a user's synced Claude Code settings changed) carry two optional, nullable string fields. `new_checksum` is the checksum of the user's synced memory or settings after the change. `previous_checksum` is the checksum from before the change, and it is null when the store did not exist. So when a change creates a user's memory or settings store, expect a null `previous_checksum`, since there was no earlier store to checksum.